Marta runs the Linux machines that host her company's Claude Code cloud sessions. Her startup script reads the instructions Anthropic sends for each session, glues her team's long style guide onto them, and hands everything over as one string. After the guide grew, sessions began dying before they started.

Her script is a wrapper script, which the runner in a Claude Code self-hosted environment (public beta on Team and Enterprise plans) starts in place of the Claude Code binary. On Linux, joining the control plane's prompt and your own text into one `--append-system-prompt` argument fails once that argument reaches 128 KB. The runner logs a line like this:

```text
Session <id> finished: failed — reason: child exited 126: /opt/wrapper.sh: line 9: /usr/local/bin/claude: Argument list too long
```

On Claude Code v2.1.283 or later, Marta fixes it by leaving the prompt file flags in `"$@"` and passing only her own text as `--append-system-prompt`.